Working late on a support team's tooling, a developer reads a stored troubleshooting guide through Terraform and gets nothing where the text should be. He also wonders how long such a guide can grow.

Both answers concern the read-only `content` attribute of the `anthropic_beta_bedrock_memory` data source in the Anthropic Terraform provider (public beta). A memory is a text document at a path inside a memory store, and `content` holds its UTF-8 text. The attribute is `null` when the response uses `view=basic`, so he checks the `view` argument and sets it to "full". The maximum size of the content is 100 kB (102,400 bytes).

```hcl
data "anthropic_beta_bedrock_memory" "guide" {
  memory_store_id = "memstore_..."
  memory_id       = "mem_..."
  view            = "full"
}
```